Samuel, a graduate student, is about to share his Node Model Context Protocol (MCP) server with his lab. He wants it set up to launch as a command and wants a clear test of whether it is finished.

The quality checklist in the mcp-builder skill's Node/TypeScript SDK v2 guide (anthropics/skills) covers both. For project setup, `bin` should point at `dist/index.js`, and `src/index.ts` should start with this line:

```typescript
#!/usr/bin/env node
```

Verification has two conditions. `npm run build` must complete without errors, and the self-check script must pass against the built server. That script starts the built server, calls its tools as a client would, and exits non-zero on any failure. The guide's sample script runs with:

```bash
npm run build && npm run smoke
```

Samuel sets `bin`, adds the first line, and runs both steps before sharing.